Halfway through long runs, a wedding planner app's assistant loses access to an outside calendar service, and the developer has written a timer that swaps in fresh login tokens by hand. Claude Managed Agents covers this with vaults. The optional `vault_ids` array on session creation takes vault IDs (`vlt_*`), which supply MCP credentials with auto-refresh, as well as `environment_variable` secrets that are substituted at egress. If the calendar is reached through an MCP server, its credential belongs in a vault.

```ts
// TypeScript SDK; vaultId holds a vlt_* ID
const session = await client.beta.sessions.create({
  agent: agent.id,
  environment_id: environmentId,
  vault_ids: [vaultId],
});
```

The field is create-only. A session update request that sets `vault_ids` is rejected, so the app must know which vaults a run needs before starting it.